**Q: I've managed Google Ads accounts for years. Which campaign types does the Google-specific skill in Adspirer Search Ads actually support?**

Five types are named for `adspirer-search-google-ads`, the Google Ads skill in the Adspirer Search Ads plugin for Claude: Search, Performance Max, Demand Gen, YouTube and Display. The skill both creates campaigns and manages them, working through Adspirer. Below the campaign level, it is meant for the day-to-day pieces of a Google Ads account, including keywords, search terms, quality score, bid strategies and sitelinks. Its reach is wider than the plugin's name suggests, since YouTube, Display and Demand Gen campaigns are included alongside Search.